To detect finished answers, a developer at a gardening advice site wrote a filter that searches each reply for some closing marker. He heard that Claude emits one, yet his filter never matches anything. The marker he has in mind is the end-of-sequence token. For Claude on Google Cloud's Vertex AI, it is a special signal that Claude uses to indicate it has reached a natural conclusion, and it is not visible text. Searching the generated words will therefore not reveal it. Producing this token is one of three conditions that stop generation, alongside reaching the max tokens limit set in the request and encountering a predefined stop sequence. He can drop the filter and read the stop reason that Vertex returns to his server with each response.